**Which organizations fit a lightweight entity tracker**

Two kinds of organization are the intended users: smaller ones that have no registered agent support, and ones that do have an agent and want a light layer over the agent's data. Companies with complex multi-entity structures are told not to treat the tracker as a substitute for a service like CT Corp or National Registered Agents, since such providers bring dedicated compliance teams and direct relationships with the states. That is how the entity-compliance skill, in the corporate-legal plugin of Anthropic's claude-for-legal repository, positions itself.